# Design note: monthly department chargeback with the Claude Enterprise Analytics API

**Goal.** Give finance a monthly Claude spend figure for each department, produced by a scheduled job.

**Data source.** The Claude Enterprise Analytics API offers programmatic access to users ranked by tokens used or dollars spent, and to usage and cost trends over time. Trends can be broken down by product, model, RBAC (role-based access control) group, context window, region, or service tier (standard vs. fast).

**Decision 1: group by RBAC group.** The cost report grouped this way yields per-department spend directly, so the job doesn't need to export per-user rows.

**Decision 2: request the key from the Primary Owner.** The organization's Primary Owner creates it under Organization settings > API, with the `read:analytics` scope.

**Decision 3: one request per calendar month.** A request can be at most 31 days wide, which fits any month. Backfill is limited, because a window must start within the last 365 days and no earlier than January 1, 2026. A quarterly figure therefore takes several requests.

**Decision 4: close the books late.** Cost and usage data usually arrives within about four hours, occasionally as late as 24, but it can be revised until seven days after the end of the month it belongs to. The final run for March is therefore scheduled after the seventh day of April has passed. Any earlier figures are labeled provisional.

**Not in this job.** Engagement endpoints (users, skills, plugins and connectors, among others) run on a different schedule: they update daily and lag by roughly one day. An adoption report built on them should be timed separately.